# How to buy more seats on a Claude Enterprise plan

These steps apply to Claude Enterprise plans on the current model, where each user holds a single seat type called the Enterprise seat.

## Before you start

Confirm your role first. Click your name or initials in the lower left corner, and your role appears next to your organization's plan type. Among the built-in roles, Owner and Primary Owner are the only ones that can purchase seats and open **Organization settings > Organization and access**. A member with a custom role can purchase seats as well, provided that the role's Billing permission is set to "Can manage."

There is no need to wait for renewal. Seats can be added at any point in the annual term. Anthropic prorates each new seat for the remainder of the billing cycle and charges for it immediately, so be ready for the charge when you confirm.

## Steps for an Owner or Primary Owner

1. Log in with your Owner or Primary Owner account.
2. Open **Organization settings > Organization and access**.
3. Under **Total seats**, click "Manage."
4. Click "Add or change seats."
5. Enter the number of seats that you want to add.
6. Review your changes and the prorated charge.
7. Click "Confirm & purchase" to finalize.

Step 6 shows what the added seats cost for the rest of the current billing cycle, so check both the seat count and the amount there before you finalize the purchase in step 7.